**Q: Quick check on the numbers: in social-content-engine, a 10-row campaign with 4 design candidates per row works out to roughly 200 Canva API calls?**

Yes, going by the figures in the gotchas file for the social-content-engine skill in Anthropic's small-business plugin. Ten rows with 4 candidates each, meaning 4 alternative designs per calendar row, generates 40 designs. The file puts the cost of each design at about 5 calls (autofill, export and polling), which brings the total to about 200 API calls. It also says that Canva caps API usage at 100 requests per minute per token, and that the math gets worse with parallelism.